The Landbot plugin, which Landbot made and lists in the Claude Marketplace, is used to build and publish AI agents and chatbots from a coding agent. Its listing names three jobs for those agents and chatbots: qualifying leads, booking meetings and answering customer questions. It also names two places where they do this work, the user's own website and WhatsApp.